**Looking for a switch that doesn't exist**

A consultant sells a reporting tool that several companies connect to their Claude Enterprise organizations. For one customer, uploaded files come back with their classification markings. For another, they never do, and the consultant has searched the admin settings for a toggle to enable them.

There is no such toggle. Microsoft Purview sensitivity labels (MIP labels, such as Confidential) in the Compliance API are in beta for Claude Enterprise organizations, with nothing to turn on. Some organizations don't get them at all; examples are those on a HIPAA-ready Enterprise plan and those with zero data retention.

For an organization that doesn't get labels, the `purview_sensitivity_labels` field is absent or `null`. The reporting tool should accept both forms and display the label as unknown. The consultant can ask the second customer whether its organization is in one of those groups, since that is one possible cause of the gap.